An Enterprise admin who wants roles and defaults to remain on Claude Fable 5.1 or Fable 5 has to opt out before seven days have passed since the newer model's launch. Without an opt-out, the newer model is added at that point to each role with any Fable model enabled, and defaults pointing at a Fable model move to it. Until then it is unavailable unless an admin turns it on. This rollout applies to Claude Fable 5.2 on Enterprise plans.